Callum's receiving endpoint was down overnight. It is healthy again, yet no events arrive, and he is about to delete the registration and rebuild it.

A refresh is enough. In the MCP Events Extension (SEP-3415, 2026-10-05), a server can suspend webhook delivery after repeated failures, shown as `active: false` in `deliveryStatus`, the field in the refresh response that surfaces delivery problems. A successful `events/subscribe` refresh is the client's liveness signal. It sets `active` to `true`, and if delivery had been suspended, the server resumes retrying pending events.

Callum calls `events/subscribe` again as the same authenticated principal, with the same `delivery.url`, `name` and `arguments`, and passes his last persisted `cursor`. Changing any of those four key components would address a different subscription instead of reactivating the suspended one.